**OperationOutcome for a failed FHIR transaction**

OperationOutcome is the resource returned as the body when a FHIR transaction fails, according to the bundle reference of the `fhir-developer` skill in Anthropic's Claude for Healthcare plugin. The HTTP status is 400 Bad Request and the entire transaction is rolled back. In the skill's example, `Observation.status` is missing, so the issue has severity `error`, code `required`, a `diagnostics` message and an `expression` that identifies the failing entry.

```json
{
  "resourceType": "OperationOutcome",
  "issue": [{
    "severity": "error",
    "code": "required",
    "diagnostics": "Observation.status is required",
    "expression": ["Bundle.entry[1].resource"]
  }]
}
```